# Worked example: one webinar folder in Claude Cowork

A marketer wants drafts from an April platform overview webinar. She gathers the materials into one working folder on her machine:

```
Webinars / apr-platform-overview
  platform-overview-transcript.txt
  platform-overview-slides.pdf
  attendee-questions.txt      (optional)
  brand-voice-guide.pdf       (optional)
```

In the Claude desktop app she gives Claude access to this folder. Nothing needs to be pasted into the chat, because Claude Cowork reads the transcript and slides where they sit.

Her prompt asks for a blog post, a LinkedIn thread, and three short social posts. Spelling out those formats tells the skill which channels it is writing for, so the webinar's main insight is shaped differently each time. For the blog it can become a 1,000-word article with H2 headings, and for LinkedIn a seven-part sequence that opens on a hook.

Claude saves each draft as its own file in `apr-platform-overview`, alongside the transcript and slides. She opens them locally and decides she wants a stronger blog post, so she makes two changes. First, she drops an article she likes into the folder, which gives Claude a structure and voice to match. Second, she adds this to her request:

```
draft three versions with different angles
```

With three versions to compare, she can keep the one that works best or mix the best lines. She takes the opening from one version and the body from another, then publishes through her usual tools.